**Change request: put the `analytics` workspace under an AWS KMS key**

*Product:* Claude Platform, through the Claude Console
*Performed by:* an Organization Admin
*Summary:* Attach a customer-managed encryption key (CMEK) held in AWS KMS to one workspace. The organization has legacy zero data retention (Legacy ZDR), which adds two clicks.

**Work already finished**

Claude Platform treats adding a key, verifying it and attaching it as three separate actions. The first two are complete: the key is in the **Encryption keys** list, and **Verify** returned **Connected**. The workspace isn't using the key yet.

**Steps**

1. Open the Data retention page. The dropdown menu at the top was set to **Organization** to display **Encryption keys**. Switch it to `analytics`.
2. Select **Standard data retention**. In a Legacy ZDR organization, the **Encryption key** setting stays hidden until this is chosen.
3. Under **Encryption key**, select the key and click **Save**.
4. After **Save**, click **Accept** on the data retention terms, which Legacy ZDR organizations must do. Also tick the box confirming that the CMEK documentation was read, and click **Confirm**.

**Evidence of success**

The Console reports **Workspace settings updated.** Anthropic's calls to the key show up in the cloud provider's audit log once the key takes effect, so the AWS administrator looks for them from that point.

**Rollback**

None exists. An attached key can't be taken off the workspace or exchanged for a different one, and Anthropic can't recover the protected data if the key is deleted. The approver should confirm the workspace name and the selected key before step 3 begins.